`bail` is the first argument that the `async-retry` package hands to the callback inside `downloadWithRetry`, the retry function in the Zoom plugin's Recording Download Pipeline guide. The guide uses it to end the attempts when a Zoom recording download returns HTTP 404, which it classes as a permanent error. The code passes `bail` an error reading "Recording not found" and then returns.

```javascript
// Don't retry on permanent errors
if (error.response?.status === 404) {
  bail(new Error('Recording not found'));
  return;
}
```